The AI Catalog is a decentralized, protocol-agnostic mechanism for identifying AI artifacts. As described in SEP-2127, a Model Context Protocol (MCP) proposal created on 2026-01-21, a catalog entry can link to or embed an MCP Server Card, a metadata document describing an MCP server. The catalog is responsible for domain-level discovery, and the Server Card carries the MCP-specific identity and connection details that clients use to connect and start performing MCP operations.